**Starting a Claude Managed Agents session in Python: parameter names**

*Got an agent and an environment created. How do I combine them into something that runs? Is it `agent_id` and `environment_id`?*

Only one of those guesses is right. You combine them by creating a session, which in Claude Managed Agents (beta) is a running agent instance within an environment. The agent's ID goes in a parameter called `agent`, while the environment's ID goes in `environment_id`:

```python
session = client.beta.sessions.create(
    agent=agent.id,
    environment_id=environment.id,
    title="Quickstart session",
)

print(f"Session ID: {session.id}")
```

In this Python SDK snippet, `client` is an `Anthropic()` instance, `agent` came from `client.beta.agents.create`, and `environment` came from `client.beta.environments.create`. Hold on to `session.id`, because both opening the event stream and sending events take it as their first argument.